**My prototype summarizes older turns and keeps the newest ones using Claude Opus 5.6. We're moving to Amazon Bedrock's Messages API. Can I assume the same model works?**

No, Claude Opus 5.6 is not listed there for keep-tail compaction, which is the name of that pattern. On Amazon Bedrock's Messages API, the beta (`compact-2026-09-04`) supports Claude Fable 5.1 and 5, Claude Mythos 5.1 and 5, Claude Opus 5.5, 5, 4.8 and 4.7, Claude Sonnet 5.5 and 5, and Claude Haiku 5.5.

Besides Opus 5.6, the list omits Claude Fable 5.2, Mythos 5.2, Sonnet 5.6, Opus 4.6 and Sonnet 4.6. Amazon Bedrock (bedrock-runtime) is a separate platform entry with its own list, and that list does include Claude Opus 5.6.